**Usage, Cost, and AWS Cost Explorer for Claude Platform on AWS**

**Cost** is the Claude Console page that splits Claude Platform on AWS costs by model and by workspace. Its companion, **Usage**, reports tokens by model, workspace, and dimension; its data can take a few minutes to appear after a request. On the AWS side, AWS Cost Explorer gives a combined view, showing the aggregated Claude Consumption Unit (CCU) line item.